A home-renovation app uses an agent to draft project estimates. The developer assumed that each conversation disappears when the work ends, then found that transcripts from last month's jobs still exist.

Sessions in Claude Managed Agents (beta) are stateful resources, and their transcripts persist until you delete them. A finished estimate therefore leaves its transcript in place. If the developer wants old transcripts gone, the app has to delete them.

The feature's zero data retention (ZDR) status is a related point. Claude Managed Agents is not eligible for ZDR, with one exception: self-hosted Managed Agents under Legacy ZDR. An app outside that exception should not be designed on the assumption that ZDR applies to its agent sessions, and should plan on transcripts remaining until deletion.